**Cleaning recent turns before placing them after a summary**

Recent messages carried past a threshold compaction summary (Claude API, beta header `compact-2026-01-12`) need little editing. User messages pass through as they are, and text and tool blocks keep their content. The assistant turn loses its reasoning blocks, and it is omitted if nothing remains. The two block types filtered out are `thinking` and `redacted_thinking`, as this Python loop over the conversation list `messages` shows:

```python
preserved_messages = []
for message in messages[-3:]:
    if message["role"] == "assistant":
        content = [
            block
            for block in message["content"]
            if block.type not in ("thinking", "redacted_thinking")
        ]
        message = {**message, "content": content}
    if message["content"]:
        preserved_messages.append(message)
```